**Our developers keep spinning up their own Claude Code plugin marketplaces on our GitHub Enterprise Server. I'd really rather not add each repo to the allowlist by hand. Can I approve the whole server?**

Yes. Add a `hostPattern` entry to the managed `strictKnownMarketplaces` allowlist. It is a regular expression that Claude Code tests against the host of `github`, `git`, and `url` marketplace sources, and it fits a GitHub Enterprise Server or GitLab host used this way:

```json
{ "source": "hostPattern", "hostPattern": "^github\\.example\\.com$" }
```

Keep the `^` and `$`. The pattern can match anywhere in a hostname, so only an anchored pattern is held to the whole host. Also note that a source of type `github` is always treated as having the host `github.com`.